A person who keeps files in Folder and wants to work with them through Claude can use a plugin made for that job. According to its Claude Marketplace listing on claude.com, the plugin handles four actions on files in the user's Folder folders: finding them, reading them, saving them and editing them. The Marketplace lists the plugin under the name Folder.